**The project resolved by itself, yet the client still raised an error**

This pairing has a simple cause on Claude Models on Google Cloud (Anthropic managed). The beta SDK client tries `ANTHROPIC_GOOGLE_CLOUD_PROJECT`, then `GOOGLE_CLOUD_PROJECT`, then Application Default Credentials for the project, though that last step works only for credential types that carry one. The workspace ID must be supplied unless you set the base URL or call organization-level, user profile or `/v1/compliance/` routes. For other calls, pass it at client creation or export `ANTHROPIC_GOOGLE_CLOUD_WORKSPACE_ID`.